**SEP-2484: negotiating the draft tag**

SEP-2484 (created 2026-03-27) places a requirement on two parties in a Model Context Protocol (MCP) conformance run. The conformance harness and the SDK under test must each recognize the draft spec-version tag, the conformance repository's label for the upcoming specification release, as a negotiable protocol version. The purpose is to make sure that the new requirements of a proposal are actually exercised by its scenario.